A school's timetable assistant retries failed turns by calling the library again with nothing new, on the assumption that the teacher's last request is still queued inside it. After one failure, Claude answers as if the request for a Friday room swap had never been made.

The app relies on the SDK's helper for message threads, the Claude Messages API beta feature (header `message-threads-2026-08-12`) that stores a conversation server-side, and it runs its schedule solver as an async tool. When a call to the helper fails before a response starts, the helper drops the messages passed to that call. An API error is one such failure.

The app's code therefore needs to hold on to each turn's messages until a response starts, and pass them to the helper again after a failure. That covers a teacher's text and also a solver's late result, the output delivered after the call kept running.